The Claude Console's Data retention page attaches a customer-managed key (CMEK), the encryption key held in your own key management service, to one workspace at a time. An Organization Admin opens https://platform.claude.com/data-controls/retention, chooses the workspace at the top of the page, selects the key under **Encryption key**, and saves. The same steps are repeated for every other workspace that will use the key, because the attachment isn't made once for the whole organization. Each attachment is permanent.